**Q: I SSH into my Mac and logged in to Claude Code there. Now there's a credentials file in my home folder. I thought macOS used the Keychain?**

It normally does: Claude Code on macOS keeps credentials in the encrypted macOS Keychain. What you're seeing is the fallback. When the Keychain rejects the write, for instance because it's locked during an SSH session, Claude Code saves your login to `~/.claude/.credentials.json` with file mode `0600`, the same storage it uses on Linux.

One kind of sign-in can't use the fallback. A Claude Console login that creates an API key fails until the Keychain is writable, so the Keychain has to accept writes before that login can succeed.